Hannah edits a gardening magazine and uses Claude Code to help shape articles. She has seen how Anthropic's Explanatory Output Style plugin adds teaching instructions whenever a session begins, and she wonders whether to copy that approach to build an editorial style for work that involves no programming.

The plugin's README advises a different route. It says that output styles involving tasks besides software development are better expressed as subagents than as SessionStart hooks, the mechanism that the plugin uses to inject context into each session. The README notes how the two differ: "Subagents change the system prompt while SessionStart hooks add to the default system prompt." A hook would place Hannah's editing instructions on top of the default prompt, whereas a subagent would change the prompt. The README links to the subagent documentation at https://docs.claude.com/en/docs/claude-code/sub-agents.